Middleware that wants the `anthropic` Ruby gem to retry a failure raises `RetryableError` or places it at any depth in the exception's `cause` chain. Transport failures, which come with no HTTP status, are already counted as retryable by the client. They descend from `APIError`, the same parent that `APIStatusError` has, and are raised as `APIConnectionError` or as the class beneath it, `APITimeoutError`.